Priya leads sales enablement, and each new rep spends the first morning setting up several separate Claude add-ons from a checklist she wrote. She wants one install that delivers everything.

A Claude plugin does that. It bundles skills (folders of instructions, scripts, and resources that package a workflow) with other components such as connectors and sub-agents, so the whole toolkit installs at once. There is a limit in Claude Enterprise: a plugin can't give a member a connector or capability that the member's groups don't include. If a rep's groups lack a connector that the bundle uses, installing the plugin won't supply it, because the plugin works only with what is already there. Priya's plugin also falls under the same governance posture as skills, which is the organization's rule for who may create, share, and scale customizations.